**Telling Claude what to fix on one particular line**

While reviewing what Claude pushed in a Claude Code cloud session, you can attach a note to a single line instead of describing where it is, since Claude gets every note along with its location. In the diff view, move the pointer over the line, click the **+** next to the line number, write the note and press Enter. Afterward, send a message, which is the step that hands the notes to Claude. These notes are called inline comments.